**Q: Once the buyer has picked a winner, how does that price get into my customer quote in the claude-for-manufacturing plugin, and what backs it up?**

The buyer's choice is captured in a selection record. Under the plugin's supplier-bid contract, when that record has `decision: award` for the operation on a quote line, the `quote-build` skill prices the outside-processing line from the awarded price break. The line cites the supplier, `bid_ref`, `received_at`, `decided_by` and `decided_at`, so it shows which bid was used, when it arrived, who chose it and when. The awarded bid's production lead time is handed to the date check. In the worked example:

```yaml
decision: award
decided_by: "Dana Whitfield"
decided_at: 2026-10-27T10:05:00-04:00
```